Seeing every available value at once, pressing Home or End, and clicking when in fullscreen are all supported by a slider that Claude Code added in release 2.1.326. The control fits narrow terminals as well as wide ones. Two commands use it, `/scroll-speed` and `/autocompact`.